**Q: Am I right that Emergent splits the work among several Claude instances instead of having one do everything?**

That's right. Emergent uses multi-agent orchestration, an arrangement in which different Claude instances handle specialized tasks. Anthropic's case study on the company describes four roles. One instance manages frontend work, another handles backend logic, a third focuses on testing, and a fourth manages deployment. Multi-agent orchestration is one of five core functions that Claude powers in Emergent's platform of autonomous coding agents, alongside code generation, autonomous debugging, visual testing and architecture decisions.